**We track spend and eval scores in separate dashboards, and it's a pain to tell whether a cheaper setup got worse. Does the Claude Cookbook show a way to see both at once?**

Yes. The Python notebook "Cost Optimization on the Claude API" defines its own helper for this:

```python
def results_table(rows, *, numbered=False, ref="baseline"):
```

It returns an HTML table with one row per agent configuration. The columns are config, trials (pass/n), mean pass, requests, $ / task, $ / 10k tasks, and a comparison column headed "vs baseline" by default, since that header is built from `ref`. Pass rate and dollars therefore sit on the same line for each configuration. Setting `numbered=True` adds a leading `#` column. The helper is notebook code, defined in the Claude Cookbook guide itself.